Graham sponsored the rollout at a property management company, and his status report has two lines: licenses assigned and estimated minutes saved. The board asks whether the rollout is working, and neither line settles it.

Success metrics for a Claude Cowork rollout answer three questions, and the answers should improve week over week:

1. **Are people using it?** This looks for the gap between "has access" and "has delegated a task."
2. **How deeply?** This asks whether users are actually completing work or just chatting.
3. **Is it paying off?** This looks beyond "time saved" to whether Cowork is being used for work that matters.

Licenses assigned shows only access, and minutes saved is the measure that the third question looks past. Graham restructures the report into three columns, one per question, and updates it weekly. When a column underperforms, he checks the earlier questions first.